Lucía's recruiting tool schedules Zoom interviews for hiring managers. The first renewal of a manager's access succeeds, but the next one fails with the number 4735, and she needs to know where to look.

According to the Zoom plugin's OAuth token lifecycle guide in Anthropic's knowledge-work-plugins repository, a refresh that fails with "Invalid refresh token" (4735) is caused by using an old refresh token after it was rotated. Rotation means each refresh returns a new refresh token and invalidates the previous one.

The guide gives two checks. In the database, confirm that the new refresh token is being saved. In the code, confirm that both `access_token` and `refresh_token` are updated. Lucía looks for the mistake the guide shows:

```javascript
await updateUserTokens(userId, { access_token }); // Refresh token not updated!
```

The correct call also passes `refresh_token`.